**Which Claude Code variable removes which part of `output_config`?**

*Q: I set `CLAUDE_CODE_DISABLE_EXPERIMENTAL_BETAS=1` to cure `output_config` errors behind our gateway. That clears the whole field, right?*

Not entirely. The `output_config` body field holds effort, structured-output format, and task budget settings. `CLAUDE_CODE_DISABLE_EXPERIMENTAL_BETAS=1` takes out the format and the task budget, while effort stays in the request.

A narrower switch exists for developers who want to drop just the structured-output format:

```bash
export CLAUDE_CODE_DISABLE_STRUCTURED_OUTPUTS=1
```

That variable needs Claude Code v2.1.288 or later. Neither one removes the effort setting from `output_config`. The gateway-side alternative is to forward the field and its beta headers together.